Waiting on a customer or another team can stall a follow-up, so in Anthropic Japan sales rep Shahboz Ibragimov's Slack workflow Claude schedules its own check-back day. In the example from his October 16, 2026 post, it set a reminder for Tuesday to see whether the customer had replied and whether the deal desk had answered a ticket. The status update goes into the original thread, and any nudge is written as a draft that Ibragimov is tagged to send. This is handled by Claude Tag, Claude's seat in the Slack workspace.